**When saves in claude.ai stop changing what members are served**

Someone saves an organization-owned plugin in claude.ai, yet members of the Claude Enterprise organization keep getting the same version. This is the expected result if a script earlier chose the served version by API. Two events end that condition: a person picks a version in claude.ai, or a publish into the plugin succeeds. The plugin remains fixed to a chosen version, or pinned, after either one. The cause is a pin set through the Plugins API, which every successful call to `POST /v1/organizations/plugins/{plugin_id}` applies.